**Our clinic deadline report shows full detail for the next two weeks and then just a number for everything later. Is that how it's meant to look?**

Yes. The report template for the `/deadlines` skill in the legal-clinic plugin (anthropics/claude-for-legal) sorts deadlines into five urgency groups. Overdue items come first, flagged for immediate attention, with a column for days overdue. After them come deadlines due today or within the next 3 days, those due in 4-7 days, those due in 8-14 days, and finally those beyond 14 days. That last group is shown as a count only. To see the details behind the number, widen the horizon:

```
/deadlines --report --horizon=30
```